Seven calendar days is the time a platform has to answer a finding of possible misuse under Enterprise Frontier Safeguards (EFS, in beta) on Claude Models on Google Cloud (Google managed). Missing the deadline means Anthropic may take action. The answer is a JSON file, written after an investigation to `gs://YOUR_BUCKET/review-responses/CASE_ID.json` and named for the finding's `id`. It goes in the same bucket where automated review's finding appeared under `review-cases/`. EFS calls such a finding a Safety Case.